**Q: I assume Ramp and Expensify card charges stay out of the list of bills to pay when Claude processes payables. Is that how Anthropic's Small Business plugin handles them?**

That is correct. The plugin's ap-processor skill says a Ramp or Expensify charge must not be staged as a payable (a bill still owed), because it is already paid. Staging it creates a liability that does not exist and sets up a genuine double payment. The mistake the skill describes is processing the card feed and the bill inbox into the same payables list. Claude is told to code card charges to their accounts without staging them for payment, keep them in a separate bucket, and say so in the summary.